A warehouse tool server accepts any request that has a bearer token, and one debugging tool echoes the request headers back in its output. Its owner is about to open it to restocking agents from a self-hosted Claude Managed Agents deployment.

Those agents hold access tokens obtained through workload authorization grants, the JWTs that the deployment signs and trades at an authorization server. An MCP server in this flow verifies or introspects the token before it acts on a request. Either method has to check four things: the issuer, the expiry, the scope, and the audience. A missing or invalid token gets `401`, and a missing scope gets `403`.

The header echo has to go as well. The MCP server keeps tokens out of tool results and out of tool descriptions, so the debugging tool must drop the token from what it returns.